**Q: I'm new to the Modal self-hosted sandbox demo in claude-quickstarts. My guess is that every work item the webhook pulls gets a brand-new Sandbox, no questions asked. Is that how it goes?**

No, the webhook app behaves differently in two cases. In the Modal demo in Anthropic's claude-quickstarts repository, `modal_sandbox_webhook.py` drains the work queue of a self-hosted environment, whose work items stand for managed-agent sessions to run. First, it skips any work item whose environment is wrong or whose ID has the wrong shape. Second, if the session already has a live Modal Sandbox, the app reuses that Sandbox instead of starting another.

When it does create one, `modal app logs self-hosted-sandboxes` shows a line like this:

```
[webhook] work=... session=... sandbox=sb-... (created)
```